Scheduled tasks in Claude Tag, the product for working with Claude in workspace channels, are set up by asking. Anyone on the team can tell Claude to put a task on a schedule, for example a recap every Monday morning. Ongoing work like this is set up once, and Claude then runs it on its own until someone stops it.